The editorial handbook at Nadia's magazine has grown long, and she wants to paste much of it into her copy-editing agent's instructions. She also wants to remove an outdated blurb that still calls the agent a weekend experiment.

The beta Update Agent endpoint of Claude Managed Agents on Amazon Bedrock (`POST /anthropic/v1/agents/{agent_id}`) handles both in one request. `system`, the system prompt, accepts up to 100,000 characters, so her excerpt must fit within that length. `description` is much shorter, with a limit of 2,048 characters. Either field keeps its value when the request omits it, and either is cleared by sending null.

```json
{
  "system": "You are a copy editor. Follow the house style rules below.",
  "description": null
}
```

This body sets the system prompt and clears the description.